**How do I say yes or no to a paused tool call?**

*New to Claude Managed Agents. My session has a tool call waiting for approval, and I have the user's answer in my Python app. What do I send back, and which ID goes in it?*

Send a `user.tool_confirmation` event to the session. Put the ID of the tool-use event itself in `tool_use_id`, and set `result` to `"allow"` or `"deny"`. With the async Python SDK's beta sessions API it looks like this, where `call` is the tool-use event you received and `approved` is the user's decision:

```python
sessions = AsyncAnthropic(max_retries=10).beta.sessions

await sessions.events.send(
    session.id,
    events=[{
        "type": "user.tool_confirmation",
        "tool_use_id": call.id,
        "result": "allow" if approved else "deny",
    }],
)
```

Permission policies on custom tools first appeared in `anthropic` 2.19.0, so use that version or later if the call is a custom tool.